"Claude said it would convert the map files, but nothing was converted." A cartographer prototyping a map-tile pipeline with cURL had declared shell and file-editing tools, sent one request, and found only a block describing a command in the response.

That response is the expected one. The Claude API's bash tool (`bash_20250124`) and text editor tool (`text_editor_20250728`) are client-executed, and each call has three steps:

1. Claude returns a `tool_use` block that describes the action.
2. The developer's code performs the action locally.
3. The code sends back a `tool_result` holding the outcome.

The API is also stateless. It keeps no shell session and no filesystem between turns, so the application maintains both. If the converted tiles from one turn are needed in the next, the pipeline's own machine has to keep them. Commands and paths are untrusted model output and need checking before they run.